Noor leads a team with more than one cloud environment set up for Claude Code, and she starts cloud sessions from her command line several times a day. Nearly all of them belong in the same environment, and she wanted that to be the standing choice.

The Claude Code command `/remote-env` chooses the default cloud environment for cloud sessions that you start from the CLI:

```
/remote-env
```

Noor runs it inside a Claude Code session and selects the environment she uses most, which becomes the default for the cloud sessions she launches from the CLI. The command shouldn't be confused with the similarly named `/remote-control`, which makes the current session available for Remote Control from claude.ai.